A catering business owner is proud of a polished passage about her kitchen and menus, but the school district's request asked how she would handle deliveries. According to the drafting reference of the grant-rfp-writer skill in Anthropic's Small Business plugin, this is the single most common scoring failure in proposals: a well-written section that answers an adjacent question instead of the one asked. Its rule is "Answer the question that was asked."

The method is to re-read the requirement after drafting and check it literally. The caterer sets the district's wording next to her draft and asks whether her paragraphs address deliveries. If they describe the kitchen instead, she rewrites them to answer the delivery question, however well the first version read.